`environments.update` has a narrow scope on Claude Models on Google Cloud (Anthropic managed). This Google Cloud IAM permission authorizes exactly one route, `POST /v1/environments/{environment_id}`, which changes the environment itself. It does not extend to the work items found under that environment. Those belong to a distinct permission, `environments.processWork`, which is the one checked when a self-hosted sandbox worker updates an item through `POST /v1/environments/{environment_id}/work/{work_id}`.